Lukas, a contract developer, has finished a set of email designs for a bicycle rental company and now has to hand them over. The company's staff will load the HTML into their own sending tool, and they have asked for a text-only version, a list of every image used and notes on how to reuse the files later.

The email-template-export skill, included in the Email Template Design – Automations.app plugin in the Claude marketplace, assembles that handoff. According to the listing, it packages the HTML email templates, plain text, token mappings, an asset inventory and instructions for reuse or custom HTML import. The plain text meets the text-only request, the asset inventory lists the assets, and the instructions cover later reuse or importing the HTML. The listing also says no account is required to export HTML.